# Decision Guide: Resending a Request After an External Keys Error in the Claude API

The External Keys endpoints of the Claude API, which manage an organization's external key configs, define four error codes. Three of them share HTTP status 400: `external_key_in_workspace_policy`, `external_key_validation_failed` and `external_key_validation_timed_out`. The fourth, `external_key_changed`, uses HTTP status 409. Because one status covers three codes, the `error_code` value is what tells the 400 cases apart. Three of the four codes concern validation, and each calls for its own response.

**If the code is `external_key_changed` (409):** send the request again. The external key changed while the request was validating it.

**If the code is `external_key_validation_timed_out` (400):** wait a moment first, and then send the request again. Anthropic's validation of the External Key did not finish in time, and the request was refused for that reason.

**If the code is `external_key_validation_failed` (400):** read the error message. The External Key failed Anthropic's validation and the request was refused, and the message gives the reason if there is one. A reason is not always present.

The two validation errors with status 400 are easy to confuse. A timeout says that Anthropic's validation did not finish in time, while a failure says that the key did not pass it. Anthropic's guidance to resend applies to `external_key_validation_timed_out` and `external_key_changed`, and only the timeout includes the instruction to wait a moment before doing so.